Terraform is a supported way to manage Claude Platform resources. The support includes importing, which brings resources that already exist under Terraform's management. Credentials are specified by kind of resource, so a developer setting this up checks which credentials each resource kind needs and does not assume that one answer applies to every kind.